**Before I sketch any architecture for routing support tickets with Claude, what should I go and check first?**

Look at the APIs that your support ticketing system provides, because they settle which of two designs you use. A push-based design has the ticketing system send a webhook event to your routing service, and the service classifies the ticket's intent with Claude and routes it. A pull-based design has your code fetch the latest tickets on a schedule and route them when it fetches. One piece of work belongs in your plan whatever you find: the Claude-based routing script has to be wrapped in a service under both designs.